A small team maintains a chat-ops bot that posts an organization's daily Claude usage into a team channel. Its HTTP client still identifies itself with the library's default name, and a contributor asks whether the bot ought to announce itself.

For integrations built on the Usage and Cost API, Anthropic recommends setting the User-Agent header, because it helps Anthropic understand usage patterns. The form shows an app name, a version and a URL:

```text
User-Agent: YourApp/1.0.0 (https://yourapp.com)
```

The team swaps in the bot's own name, release number and homepage, and sends the header on calls to `/v1/organizations/usage_report/messages` alongside `anthropic-version: 2026-10-21` and `x-api-key: $ANTHROPIC_ADMIN_KEY`. Authentication still comes from the Admin API credential. The Usage and Cost API is a legacy API supported for Claude Console organizations; anyone starting a new integration should use the Usage and Cost Analytics API, which is in beta.